**I want to run the Claude Cookbook notebook on migrating from the OpenAI Agents SDK. What do I install, and can I just grab the newest `openai-agents`?**

The notebook, published March 9, 2026, installs its Python packages with a pinned version:

```bash
pip install "openai-agents==0.9.3" claude-agent-sdk python-dotenv
```

It runs both the OpenAI Agents SDK and the Claude Agent SDK live, so your `.env` file needs both `OPENAI_API_KEY` and `ANTHROPIC_API_KEY`.

Be careful about upgrading. `openai-agents` is pinned to 0.9.3 because the package is pre-1.0 and its API changes frequently. If you bump the version, re-verify the signatures of `Agent`, `Runner` and `@function_tool` before relying on the notebook's code.